# One model, several platform names: deploying Claude Fable 5.2 and Claude Mythos 5.2

Claude Fable 5.2 and Claude Mythos 5.2 keep the same model ID on most platforms. Amazon Bedrock is the exception. Claude Mythos 5.2 is also restricted to organizations verified through Anthropic's verification programs, so its column below applies only to them.

| Platform | Claude Fable 5.2 | Claude Mythos 5.2 |
| --- | --- | --- |
| Claude API | `claude-fable-5-2` (all customers) | `claude-mythos-5-2` |
| Claude Platform on AWS | `claude-fable-5-2` | Not among its platforms |
| Amazon Bedrock | Inference profile ID | Inference profile ID |
| Claude Models on Google Cloud (Anthropic managed) | `claude-fable-5-2` | `claude-mythos-5-2` |
| Claude Models on Google Cloud (Google managed) | `claude-fable-5-2` | `claude-mythos-5-2` |
| Claude in Microsoft Foundry | `claude-fable-5-2` | `claude-mythos-5-2` |

On Claude in Microsoft Foundry, both models run on Anthropic infrastructure.

Amazon Bedrock adds two conditions. Requests go to the `bedrock-runtime` endpoint, which is the only Bedrock endpoint that serves these models, and they identify the model with an inference profile ID. In Python configuration, the difference looks like this:

```python
model = "claude-fable-5-2"                    # Claude API
model = "global.anthropic.claude-fable-5-2"   # Amazon Bedrock
model = "global.anthropic.claude-mythos-5-2"  # Amazon Bedrock, verified organizations
```

The two `global.anthropic.` values are examples of inference profile IDs. Claude Platform on AWS and Amazon Bedrock are separate platforms, and only Bedrock uses the profile form.

A data rule accompanies both models. Claude Fable 5.2 and Claude Mythos 5.2 are Covered Models that require 30-day data retention. Unless Anthropic expressly authorizes it, neither model can be used under legacy zero data retention (Legacy ZDR).